# Message to a security lead: what the new SIEM event means

Hi Dana,

You asked about the event that reached our security information and event management (SIEM) console from the Claude Compliance API Activity Feed. It is a Security posture activity, with type `org_security_control_attestation_updated`. The part that describes the change reads:

```json
{
  "control": "directory_sync_enabled",
  "action": "attested",
  "status": "accepted_risk"
}
```

A security control is one recommended setting or practice, and the `control` field says which one is concerned. An attestation is a statement that a person records about a control. The `action` field tells us what happened to that attestation, while `status` gives its value.

In this event, `attested` means the control had no attestation before and now has one. That word alone does not say the control is in place. For that you read `status`, and `accepted_risk` (Accepted risk) says the control is not in place and the organization accepts the risk.

You also asked why the console showed nothing of this type earlier. Our requests were returning an empty `data` array, which is a valid response. The feed holds only the changes made since it began recording these activities for our organization, so it has nothing to return until somebody makes or changes an attestation. I verified the setup in the usual order: I confirmed that our organization has these activities, a colleague attested to a control, and I repeated the request after a while. The event you are looking at is that attestation.

Regards,
Tomas